**`ant auth login --scope org:admin`**

The command below provides an OAuth access token with the `org:admin` scope, the credential required by the Claude API's Federation endpoints.

```
ant auth login --scope org:admin
```

It is one of two ways to get such a token; the other is a workload identity federation rule. The Federation endpoints, which manage federation issuers, federation rules and the workspaces of those rules, do not accept Admin API keys in place of the token.